How long does it take to chart a tangled piece of software? An operations manager at a freight company asks this after customers report a string of glitches in a system nobody fully understands. One reported case comes from T-Mobile. According to Anthropic's December 17, 2026 article, T-Mobile used Claude to map one of its most complex systems over a single weekend and to propose fixes for problems customers had recently experienced. Mapping is a regular first step there: teams ask Claude for a knowledge graph, a map of how a system works and what it connects to, before changing code. The weekend figure describes a single case, and the fixes were proposals. At T-Mobile, engineers assess proposed fixes and decide what moves into production.